# Code review: a Claude Code managed settings policy for plugins

The author's stated goals were to stop Claude Code from updating itself while plugins stay current, to allow only the company marketplace, and to keep `deploy-helper` off every machine.

```json
{
  "strictKnownMarketplaces": [
    { "source": "github", "repo": "your-org/your-marketplace" }
  ],
  "extraKnownMarketplaces": {
    "your-marketplace": {
      "source": { "source": "github", "repo": "your-org/your-marketplace" },
      "autoUpdate": true
    }
  },
  "env": {
    "DISABLE_AUTOUPDATER": "1"
  }
}
```

**`env` does more than intended.** `DISABLE_AUTOUPDATER` halts Claude Code's own updates and also switches plugin auto-update off for every marketplace. Adding `FORCE_AUTOUPDATE_PLUGINS` next to it keeps the plugin updates running.

**Nothing blocks `deploy-helper`.** `strictKnownMarketplaces` is an allowlist of marketplace sources, so it can't single out one plugin listed in an allowed marketplace. The block belongs in managed `enabledPlugins`, with the value `false`.

**`--plugin-dir` is still open.** This flag loads a plugin for one session, and the allowlist doesn't apply to it. The setting that rejects it is `disableSideloadFlags`.

Keep the two marketplace keys, add the first two keys below, and replace `env`:

```json
{
  "enabledPlugins": {
    "deploy-helper@your-marketplace": false
  },
  "disableSideloadFlags": true,
  "env": {
    "DISABLE_AUTOUPDATER": "1",
    "FORCE_AUTOUPDATE_PLUGINS": "1"
  }
}
```

**A note for a later freeze.** If the team ever drops `FORCE_AUTOUPDATE_PLUGINS` to stop plugin updates, any plugin with a `command` source will go on refreshing. `DISABLE_AUTOUPDATER` doesn't reach those plugins: every session, Claude Code re-runs the command of each enabled one and installs the output when it has changed.